**A knitting pattern finder and a filtered page address**

The maker of a knitting app wants hat patterns from one yarn shop. She pastes `example.com/patterns?type=hat` into the permitted sites for searching and `example.com/*` for opening pages. Both are rejected.

Claude Managed Agents treats paths differently per tool. A `web_fetch` domain cannot carry a path at all. A `web_search` domain can have a path suffix, provided the path has no spaces, `?`, `#`, `$`, `,`, `|`, `^` or `!`. A single trailing `/`, as in `example.com/`, is ignored. The corrected Python toolset:

```python
tools = [
    {
        "type": "agent_toolset_20260401",
        "configs": [
            {"name": "web_search", "allowed_domains": ["example.com/patterns"]},
            {"name": "web_fetch", "allowed_domains": ["example.com"]},
        ],
    }
]
```

Plain hostnames remain preferable for `web_search`, because the search provider matches path suffixes as URL patterns and not as strict host rules.